Changing how often memory syncs, or how deleted files are handled, isn't possible with the `ant` CLI worker for self-hosted Claude Managed Agents, because it sticks to the defaults. Custom settings require building the worker in code, whether that happens in a webhook handler or anywhere else. At construction, you give `EnvironmentWorker` the options named, in Python, `memory_sync_interval` for timing and `memory_sync_deletions` for deletions. Memory stores in self-hosted sandboxes are a beta feature.